After cache diagnostics returns `previous_message_not_found` for a Claude Messages API request, one thing to confirm is whether both requests came from one workspace, since the comparison requires it. The method depends on the platform. Developers using Claude Models on Google Cloud (Anthropic managed) look at each request URL and match the workspace IDs found there. Developers using the Claude API inspect both responses and match the header named `anthropic-workspace-id`.